# Vaults and credentials compared: creating and listing in the Claude API's beta Vaults API

The Claude API's beta Vaults API manages vaults and the credentials held inside them. The two resources follow one pattern, and the create and list endpoints show it clearly.

| Operation | For vaults | For credentials |
|---|---|---|
| Create | `POST /v1/vaults` | `POST /v1/vaults/{vault_id}/credentials` |
| List | `GET /v1/vaults` | `GET /v1/vaults/{vault_id}/credentials` |

**What matches.** In both columns, creating and listing share a single path, and the method decides which one happens: POST creates, GET lists. The match extends past these two rows. Vaults and credentials have the same six operations, which are create, list, retrieve, update, delete and archive.

**What differs in the path.** A new vault is created at the top level, with no identifier in the URL, and the list of vaults is fetched from that same top-level path. A credential is created inside a particular vault, so its path carries that vault's `{vault_id}` followed by `/credentials`. Listing is scoped the same way: `GET /v1/vaults/{vault_id}/credentials` lists the credentials of the vault named in the path.

**What differs in the operations.** Credentials have a seventh operation on top of the shared six, which validates an MCP OAuth credential. Vaults have no counterpart to it and stay at six.

A developer who knows the two vault calls can derive the two credential calls by keeping the method and extending the path from `/v1/vaults` to `/v1/vaults/{vault_id}/credentials`.